**My Helm setup for an MCP tunnel failed. Which files matter when I add our forward proxy?**

*Claude Enterprise. I skipped the proxy part the first time around.*

Keep the files you already wrote, because the forward proxy setup needs them. On Helm that means `values.yaml`. On Docker Compose it means `docker-compose.yaml` and `.env`. A stack that is already running needs those same files.

For a brand-new install, the order matters: work through the forward proxy setup first, and only then begin the Helm setup or the Docker Compose setup.